OWT, Medgate's consulting partner, required all pull requests (PRs) in the telemedicine provider's Claude Code pilot projects to undergo AI-enhanced review before merging. The reasoning in Anthropic's case study is that when AI accelerates code generation, the development bottleneck shifts to review and testing. Claude Code analyzed every PR for data privacy compliance, medical device regulations, security vulnerabilities and code quality. The system caught potential issues before production, ranging from data protection violations to performance problems.